A developer at a fitness studio is wiring up the buttons of a Windows app for online classes: one begins a class, one enters an existing class, and one exits. A label should show what is currently happening.

The `IMeetingService` interface in the Zoom Meeting SDK for Windows has a method for each need, according to the Windows reference in the Zoom plugin of Anthropic's knowledge-work-plugins repository. `Start(StartParam&)` starts a meeting, `Join(JoinParam&)` joins one, and `Leave(LeaveMeetingCmd)` leaves. `SetEvent(IMeetingServiceEvent*)` sets the meeting callback. All four return `SDKError`, so each call can be compared with `SDKERR_SUCCESS`.

The status label can draw on `GetMeetingStatus()`, which returns a `MeetingStatus` such as `MEETING_STATUS_IDLE` (no meeting) or `MEETING_STATUS_CONNECTING`. For information about the meeting itself, `GetMeetingInfo()` returns an `IMeetingInfo*`.